**Matching an ID prefix to its remote session field**

A value like `cse_01A0000000000000000000000` is a remote session `id` in the sample 200 response of the Compliance API's `GET /v1/compliance/apps/sessions/remote`. In that same sample, `trig_` opens a `scheduled_task_id`, `claude_proj_` opens a `claude_project_id`, `user_` opens the owner's `user.id`, and `page_` opens the `next_page` token, whose format may change without notice. An unprefixed UUID such as `00000000-0000-0000-0000-000000000000` belongs to `organization_uuid`. The endpoint is List remote sessions, covering Cowork sessions in Anthropic-managed cloud environments.